Nobody watches the background worker that writes chapters for a tabletop role-playing campaign generator. Its Rust code streams from Claude because the output limit is high, and the developer has left in an empty loop that reads every event and throws it away.

The loop isn't needed. When only the complete message matters, the Claude API Rust SDK lets the code call `final_message()` directly on a stream created with `accumulate()`:

```rust
let params = params.max_tokens(64000);
let mut stream = client.messages().create_stream(params).accumulate().await?;
let message = stream.final_message().await?;
println!("\n{} output tokens", message.usage.output_tokens);
```

The worker should still stream. With the default timeout, the non-streaming `create()` fails before sending when `max_tokens` is above 21,333, and 64,000 is well past that. Skipping the event loop keeps the streaming request while handing back one finished message.